**Beginner question: once I ask the Claude API for JSON outputs, where in the response does my data show up? And must I learn JSON Schema first?**

Your data arrives in the response's text content block, as JSON that follows the schema you sent. JSON outputs are the structured outputs feature that sets the format of Claude's response.

As for describing the structure, you have two options: write a JSON schema, or define a type in your programming language, such as a Pydantic model with the Python SDK. Either way, the description travels with the request. To pull contact details from a sales email, you would describe a name field and an email field, and the text block would contain JSON like this:

```json
{
  "name": "John Smith",
  "email": "john@example.com"
}
```